# How to install Claude Code and open a first session on macOS, Linux or WSL

Claude Code's command-line interface (CLI) runs in a terminal. Three things should be ready first: an open terminal or command prompt, a code project to work with, and a way to sign in. The last can be a Claude plan that includes Claude Code, a Claude Console account, or access through a supported cloud provider.

**1. Run the native installer.** This is the recommended method, and it updates itself in the background so you stay on the latest version. The same command serves macOS, Linux and WSL (Windows Subsystem for Linux):

```bash
curl -fsSL https://claude.ai/install.sh | bash
```

A quiet terminal is expected here, because the command displays no progress while the download runs.

**2. Check the result.** Once the installer has finished, open a new terminal window and run:

```bash
claude --version
```

A working installation answers with a version number followed by `(Claude Code)`.

**3. Start Claude Code in your project.** Substitute the real path of the project you want to work on:

```bash
cd /path/to/your/project
claude
```

**4. Log in.** The first time you use it, Claude Code asks you to log in. With a Claude subscription or a Claude Console account, follow the prompts and finish authenticating in your browser. Claude Code stores the login. One case bypasses this step: when the `ANTHROPIC_API_KEY` environment variable is set, Claude Code asks whether to use the key, and approving it skips the login prompt.

You then reach the Claude Code prompt. Above it are the version, the current model and the working directory.